Suppose a developer asks Claude, in a Claude Code session on a laptop, to message a session running on a desktop computer or a cloud session. Cross-session messaging can locate those sessions only if the laptop session is connected to Remote Control. That connection depends on signing in with a claude.ai account and meeting the remaining Remote Control requirements. Without it, Claude cannot find sessions that are in the cloud or on a different machine.